**Q: I work at a law firm, and a colleague said the Box connector for Claude has skills aimed at specific industries, including ours. Did she get that right?**

She did. The Box connector for Claude can be used with two kinds of skills, general-purpose ones and industry-specific ones, which guide common Box tasks and workflows. The connector's Claude marketplace listing names three industries: financial services, life sciences and legal. Legal work is therefore one of the areas covered, alongside the general-purpose skills.